# How to run your first `claude-security` scan on Linux

The Claude Security plugin for Claude Code includes a shell command, `claude-security`, that runs a vulnerability scan. The command scans the folder you run it in and writes its report to that same folder, and the scan runs inside the plugin's sandbox. Scan only code that you own or have permission to test.

**1. Check the machine.** The sandbox runs only on Linux and needs:

* Kernel 5.19 or later, on x86-64 or arm64
* Python 3.10 or later
* A user other than root

If your system misses any of these, run the scan in a Claude Code session instead.

**2. Put the command on your `PATH`.** In Claude Code, enter the following and follow what it prints:

```text
/claude-security:install-cli
```

**3. Choose a provider value.** A sandboxed scan needs `--provider`, which names the provider that receives your code.

| Value | Provider |
| :- | :- |
| `anthropic` | Paid plan or Anthropic API |
| `bedrock` | Amazon Bedrock |
| `vertex` | Google Cloud's Agent Platform, formerly Vertex AI |
| `foundry` | Microsoft Foundry |

**4. Run a scan from your repository.** These examples use `anthropic`:

```bash
claude-security --provider anthropic            # scan the codebase
claude-security --provider anthropic --changes  # scan this branch's changes
claude-security --provider anthropic --tui      # full-screen view
claude-security --help                          # list the other options
```

The `--tui` view needs Node.js 18 or later. On Ubuntu 24.04 or later, also add `--sudo`, which sets up the sandbox with `sudo`:

```bash
claude-security --provider anthropic --sudo
```

Before running it, note that the command doesn't load your repository's `.claude/` settings or hooks, so deny rules there don't apply.